**Worked example: "We use SAP. Connect our ERP."**

Suppose a plant running the Claude for Manufacturing plugin sends that message. Both phrases are among the requests that the plugin's `custom-connector` skill is written for, alongside "can you reach our MES," "set up a connector for this system," and "our system isn't supported." The skill exists to link the plugin to manufacturing systems that have no vendor MCP.

By the skill's account, this plant is typical. It states that neither SAP nor Infor, which it says have manufacturing's largest installed base, has an official MCP for business data. It also describes much of what runs a mid-market plant as on-prem, a decade old, and equipped with a SQL database but no API, and it treats that as the normal case.

The first half of the message is too vague for Step 1. Claude needs the vendor, product, version, deployment model and administrator, since S/4HANA cloud and ECC on-prem are different problems on different tiers of the skill's seven-tier ladder of access methods.

The second half fails Step 2, which scopes the need before access is examined. "Connect our ERP" has no boundary and cannot be built. Narrowed to one data flow, such as pulling closed work orders with actual cost so that the `quote-build` skill has real cost history, it can be.

Suppose the plant then asks whether those work orders will sync every night. The answer depends on the tier chosen. Data is live at Tiers 1 to 3, where nothing runs on a schedule, and only Tiers 4 to 7 carry a stated cadence. Claude is told never to promise a nightly sync that a live connector does not perform.